Each Friday, a garden-center chain's developer patches the system prompt to fix whichever chats failed that week, hoping tighter wording will also shrink the invoice. The invoice hasn't moved.

Anthropic's first `hillclimb` search, using the Claude API skill's configuration-search command on tau2-bench retail (September 6, 2026), found that on that workload the number of turns and the cached prefix each turn re-reads set the cost per task. Wording did not. Prompt edits changed behavior but brought no durable gain, while effort and model changes produced the savings.

One edit on Claude Sonnet 5 at `low` effort told the agent to transfer to a human only when asked. It fixed the 3 cases it targeted and broke 10 others with a generic "say what you can and can't do" template. It scored 71.9% and was reverted. Each Friday patch should be run against the full evaluation set.